Three hours of root cause analysis became a four-minute fix for one production issue at Thomson Reuters, by the account of the company's CTO, Joel Hron. He raised the example in July 2026 while discussing how he thinks about AI's return on investment. What handled the issue was an internal error-remediation tool that Thomson Reuters built on Claude.